Priya is drafting the founding document for a new Model Context Protocol (MCP) working group. Her co-organizers want to add a clause that swaps the project's usual decision steps for their own shortcut, and she wonders whether that clause would hold.

It would not. Every MCP working group and interest group follows one shared set of operating rules, adopted by SEP-2149. A SEP is a Specification Enhancement Proposal. A group's charter, the document Priya is writing, cannot override those rules, so a conflicting clause has no effect. If her co-organizers believe the shared rules themselves should change, the route is a Process SEP, which is what changing them requires. Priya should write the charter within the SEP-2149 rules and take the shortcut idea to a Process SEP if the group still wants it.